**Q: How does Anthropic's earnings-preview skill handle upside and downside cases before a company reports?**

The skill, from the `anthropics/financial-services` repository, tells Claude to build three scenarios with stock price implications: bull (optimistic), base (central) and bear (pessimistic). They go into this table, where EPS means earnings per share:

```
| Scenario | Revenue | EPS | Key Driver | Stock Reaction |
|---|---|---|---|---|
| Bull | | | | |
| Base | | | | |
| Bear | | | | |
```

Each scenario also has to answer three questions. What would need to happen operationally? What management commentary would signal it? And, for historical context, how has the stock moved on similar prints, meaning comparable earnings reports?